Every morning Carlos pastes a fresh token into his shell so that Claude Code can send telemetry to his company's collector. He already has a script that fetches the token and would like Claude Code to call it for him.

The `otelHeadersHelper` setting does this: it tells Claude Code which script generates the OpenTelemetry headers. Carlos adds the key to `.claude/settings.json`:

```json
{
  "otelHeadersHelper": "/path/to/generate-otel-headers.sh"
}
```

The value is either the absolute path of an executable file or a shell command line with arguments. A colleague on Windows whose path contains spaces has to quote that path inside the JSON value.

The script must print valid JSON made of string key-value pairs, one per HTTP header. This works only with the `http/protobuf` and `http/json` protocols. With `grpc`, Claude Code reads just the static `OTEL_EXPORTER_OTLP_HEADERS` variable and its per-signal variants.